The agent-initiated message header is added to some email that Claude handles through its Microsoft 365 connector. With a work or school account, an email that Claude sends includes the header, while Teams messages, file writes, and calendar writes aren't tagged. With a personal account, the header is on emails that Claude sends, forwards, or drafts, but it isn't on drafts that Claude didn't create or on calendar invitations.